**What does Cyera actually do? I only know the name from a Claude customer story.**

Cyera makes an AI security platform that finds and classifies an enterprise's data. The platform maps three things about that data: what is sensitive, where it lives, and who can access it. The company appears in a Claude customer Q&A because it uses Claude internally, and two of its leaders, Principal Technologist for Applied AI Joe Tustin and VP of AI Steve Klementowski, were interviewed about why Cyera standardized on Claude Cowork and what workflows its teams built with it.